**Forum answer: "Can Claude apply the fix instead of telling me about it?"**

> I paste a function into my prompt, get advice back, and retype the change by hand. Is there a Claude API feature that edits the file?

Yes. Add the text editor tool, named `str_replace_based_edit_tool`, to your Messages API request. Anthropic publishes its schema, and it gives a supported model, `claude-haiku-5-5` for example, a direct way to view and modify your text files. It is meant for debugging, fixing and improving code or other text documents.

Here is how an edit arises. Claude first examines the file or directory. After that it might issue a modifying command, and two are worth telling apart. With `str_replace`, text already in the file is exchanged for new text, which suits a wrong condition in an `if` statement. With `insert`, text is added at a specific line number, which suits a missing docstring. Your program applies whichever command arrives.

Bug fixes are only one use. Besides debugging, which runs from syntax slips to faulty logic, you can ask for refactoring through targeted edits that improve readability, structure and performance. You can request comments, docstrings or a README. You can also have Claude analyze an implementation and write unit tests for it.

Expect a loop, not a single call. The view request, your view result, the edit request and your edit result each travel separately. You still get the written explanation you are used to: it comes at the end and covers everything Claude found and changed.